**Prompts in an MCP Server**

A server built on the Model Context Protocol (MCP) can offer its clients prompts. A prompt is a pre-built, high-quality set of instructions, much like a carefully crafted template, that a client can use instead of writing its own instructions from scratch.

Structurally, a prompt is a set of user and assistant messages. When a client requests one, the server responds with a list of messages, and that list can be sent straight to Claude.

A natural objection is that users can already type their own requests. Take a document server whose user wants a file reformatted. Typing "convert report.pdf to markdown" works fine. A thoroughly tested prompt that spells out formatting, structure and output requirements would probably produce a much better result, though. The case for server prompts rests on this gap: users are able to do the task on their own, but prompts that the server's authors have carefully developed and tested give more consistent and higher-quality results.

The same reasoning determines which prompts belong on a server. Good candidates are tasks central to the server's purpose, so a server that manages documents is a fitting home for a prompt that rewrites a document in Markdown. Each prompt should also deliver value that users couldn't easily get by themselves, which means it should represent the author's expertise in the domain that the server covers.